An architect runs a one-person studio and pays for Claude Pro with a card issued in her own name. Her bookkeeper would like the invoices to carry the studio's name, and she has been writing it on the printouts by hand.

Claude has a setting for this on Pro, Max, and Ultra subscriptions purchased on the web. To use a name other than the one tied to the payment method, she goes to Settings > Billing and checks the "Use a different name on invoices" box. The box is part of adding or updating a payment method, so with a card already on file she clicks "Update" next to it to get there.

The invoices she has already paid stay as they are, since a paid, finalized invoice can't be edited or reissued.